**Q: I'm new to Claude Desktop on 3P and it seems to remember how I like things done. How does that work, and does it happen in chats too?**

That's memory. During tasks in Claude Desktop on third-party (3P), Claude writes short Markdown files recording what it has learned about you, namely working preferences, project context, and corrections. It reads them at the start of later sessions.

In Claude Desktop 20.3155.0 or later, Claude also reads and writes these files in Chat conversations outside a project, except in Claude for Government. Scheduled tasks are more limited: in a scheduled task in the Claude tab outside a project, Claude can read the files but doesn't save to them.